A credential ID in a Claude Tag Bundle changes when a person replaces the credential's secret in claude.ai. The old ID then returns `404` from the Claude Tag API, which is in beta for Claude Enterprise organizations, although the credential hasn't been deleted. To find the new ID, list the Bundle's credentials and match on name and hosts rather than on the ID that you had stored.